Priya runs a customer support team, and her afternoons vanish into the same questions. One agent asks what the refund rule says, another wants the outage runbook checked, and a third needs to know what the team agreed last month. She opens documents and pastes paragraphs back into Slack.

Claude Tag, which people call by writing `@Claude` in a Slack message, fits this work. It finds answers in connected docs and replies in the thread. Its answer-finding uses match her list: policy lookups, runbook checks, prior decisions, and answers from the Slack channel alone.

An agent posts the question in the channel where it came up, and the answer arrives with its source. Searching Google Drive, Notion or Confluence requires that connection on the channel, while answers from channel history need none.